An e-commerce team is improving its product-description generator with `/claude-api hillclimb`, which iterates on an app against a fixed eval. One round was cut off partway through. A developer starts writing a script that works out which prompts are missing and runs only those, because she worries that a restart would repeat the finished work.

She can drop the script. The hill-climbing eval runner's resume is idempotent at the (case, rep) level, where a case is one eval item and a rep is one repetition of it. Launching the same command again picks up where the run stopped. This applies when the runner was stopped at its timeout, and also when `vN/results.jsonl`, the results file for round N, holds too few rows. In both situations the fix is to re-launch the identical runner command.